Last night Jun, a game developer, left Claude Code cleaning up build scripts on a studio server. This morning he found it had paused ten minutes in, waiting for approval to run a command.

Jun was using an SSH session in Claude Desktop, which runs Claude Code on the remote server. Claude Code can stop to ask something in every permission mode, so no mode guarantees a run without questions. He can make the interruptions rarer by allowing more steps in advance, in either of two ways:

* Choose Auto mode for the session.
* Add allow rules to `~/.claude/settings.json` on the remote machine.

The file location matters. The rules belong in the server's copy of `~/.claude/settings.json`, because Desktop doesn't copy the settings in that file from his laptop. After setting them up on the server, he should start a new session.